Resolving non-critical support issues in less than 24 hours from start to finish is a goal many organizations set, although what is realistic varies a great deal with industry and complexity. On the customer side, the happiness often captured in surveys after an interaction should score 90 percent or better, and top performers frequently hit 95 percent or above. When evaluating a ticket router, Claude-based or otherwise, these measures are average handling time and customer satisfaction (CSAT) scores.